A fresh environment for every (case, rep), meaning each repetition of each case, is required in a Claude API eval. Fresh means that no files, rows, git history, env vars or cached results remain from a previous trial. Leftovers of these kinds cause three problems: an agent can read hints from an earlier run, one case's side effects can leak into another case's score, and results can start to depend on run order.